With `setting_name`, a Security posture control in Claude Platform's Compliance API points to the entry it reads in the organization's effective settings, using that entry's `name`. Controls that read no such entry have `null` there. For value comparisons in code, use `setting_name` as the lookup key in the effective settings of that same organization. Two limits apply: the lookup may come back empty, and the mapping is not one-to-one, since two controls can carry the same `setting_name`.